**Listing and terminating MCP Inspector sessions over HTTP**

Seeing which connections the MCP Inspector web backend is holding, and ending one of them, are both actions served by backend routes. The list comes from `GET /api/mcp/sessions`, and terminating a single session is `DELETE /api/mcp/sessions/<id>`. Neither is exempt from authentication: as with all other `/api` routes, a request needs the Inspector's session token, a per-launch token that exists because the backend can spawn processes on the machine.